**Handling a `send_to_user` call: what do I return?**

*I defined a tool so my Claude Fable 5 agent can message users mid-task. What should my app do when it's called, and could the text come through condensed?*

Your application has two jobs. Take the tool's input, which is the message in the `message` field, and render it directly in your UI. Then send back a simple acknowledgement as the tool result. The turn doesn't end, so the agent can carry on with its task. Condensing isn't a concern, because tool inputs are never summarized, and the content reaches your application intact. That property makes the send-to-user tool suitable for code snippets, exact figures and drafted text.